**Our two-person Zoom meeting looked sharp until a colleague switched on her camera. Is it true that a third camera ends HD?**

That matches what the Zoom plugin's HD video resolution guide says about Group HD, the HD option in the Zoom Meetings product. Group HD allows a maximum of 2 video participants, and that cap is identical for 720p and 1080p. Once a third participant turns video on, quality reverts to standard definition. The guide states this rule for Zoom Meetings and explicitly not for the SDK, so it describes regular meetings like yours and not an app built on Zoom's SDKs.